Locating the plant profile and any rate comes first when Claude for Manufacturing gathers inputs for the morning production report. A shared script handles the lookup:

```
python3 -I <this skill's folder>/../../shared/scripts/plant_setup.py find
```

It must be run from the task's own folder; changing directory into the plugin with `cd` is ruled out. After the script's `setup_page_first` step is done, the profile is read from `profile_path` and a rate, where one exists, from `rates_path`. These instructions to Claude are part of the `daily-production-report` skill.